**Android crashes from a missing or invalid language in Zoom's React Native Meeting SDK wrapper**

An absent or invalid language value can cause a crash or a thrown error on Android in apps that use Zoom's React Native Meeting SDK wrapper. The "Deprecated and Contradictions Notes" of the partner-built Zoom plugin for Claude, published in the anthropics/knowledge-work-plugins GitHub repository, locate the weakness in the wrapper's Android bridge. The value is fetched as follows and then split, with no robust null checks in between:

```
config.getString("language")
```

The code that does this is `updateMeetingSetting`.